A skill that ships a `.sh` or `.py` script, sets `allowed-tools` or `hooks` in its frontmatter, or uses `!` commands in its `SKILL.md` will be refused when it is added alone in Claude for Government. Scripts fail because they fall outside the text formats accepted in plugin packages: `.md`, `.txt`, `.json`, `.yaml`, `.yml` and `.csv`. The needed fix is shown to the administrator in the **Add plugins** dialog on the **Plugins** card.